A head of equity research is deciding how to judge a finished valuation draft. She wants to know what it must conclude, and how many upside drivers and dangers it should name.

The success criteria for Task 3 (Valuation Analysis) of the initiating-coverage skill, in Anthropic's anthropics/financial-services repository, set these expectations. The analysis should arrive at a defensible price target and provide a clear buy, hold or sell recommendation. It should identify 3-5 key catalysts, which are events that could drive the stock, and 3-5 key risks. It should also be auditable and transparent. A draft that hedges on the rating or lists a single risk falls short. The repository notes that its agents produce analyst drafts staged for human sign-off, and that nothing in it constitutes investment advice.